The `tres-erp-rule-suggestions` skill in the TRES Finance plugin for Claude Code defines a minimum set of accounts for every organization. Inventory accounts are per-asset in `by_asset` cost basis mode or per-wallet in `by_wallet` mode. The gain account has type INCOME or OTHER_INCOME, and the loss account has type EXPENSE or OTHER_EXPENSE. A fee account of type EXPENSE covers gas/network fees. Income and expense accounts follow the transaction tags present. If clearing tags such as SWAP or BRIDGE exist, a clearing account of type ASSET is also needed.